Mid-conversation system messages and per-message effort are the forms of change that keep the Claude prompt cache intact. A mid-conversation system message carries new instructions in the messages, replacing an edit to the system prompt. Per-message effort, which is in beta, changes effort in a message, replacing a change to the top-level `effort` setting. Model support differs for each form, so check both against the Claude model in use.